# Troubleshooting: a Claude Cowork plugin doesn't match how the team works

**Symptom.** You installed a plugin (a packaged set of skills built around a job) from the Anthropic marketplace in Claude Cowork. You found it under **Customize → Plugins**, clicked **Install** and approved the connectors it uses, and its skills were available immediately. The output, however, doesn't follow your team's format.

**Cause.** The skills and connectors in a marketplace plugin use a generic version of the workflow. The plugin is meant as a strong default rather than a final answer, and your team's own templates, definitions and steps are what it still has to be shaped to match.

**Fix.** Any installed plugin can be customized. Open **Customize → Plugins → [Plugin name]** and click **Customize**. This starts a new Cowork task in which you tailor the plugin together with Claude. Upload examples for Claude to use as a base, share context, or point it to specific assets. A prompt can pair real samples with the name of the skill to change:

```
Here are our last three red-lined NDAs. Update the /nda-triage skill in this plugin so the format and tone match these.
```

Claude makes the adaptation in place.

**If you may have picked the wrong plugin.** Type `/setup-cowork` in a new Cowork conversation. The skill runs a short interview about the type of work you do, and Claude then suggests the plugin that best fits your needs. Add the suggestion directly from chat, test it in that conversation, and then customize it for your team.